**`~/Claude/Projects/` and files added to a project (Claude Desktop on 3P)**

`~/Claude/Projects/` is where Claude Desktop on third-party (3P) creates a folder for files that users add to a project on the project's page, a capability of Claude Desktop 20.3155.0 or later. The app also adds that folder to the project. An exception applies when an administrator has set `allowedWorkspaceFolders` and the list doesn't allow the created folder. Claude Desktop 20.24353.0 or later then keeps the files in a folder that is on the list.